Someone drafting a user guide or keeping notes in VS Code can get Claude's help with those files, just as a developer can with source code. Documentation, notes, and code are all kinds of writing that Claude can read, create, and edit in a project. The tool for this is the Claude Code extension for VS Code.